**What the `modernize-verify` proof pack checks by itself**

The proof pack is the script-built verification that `/code-modernization:modernize-verify` produces in the Code Modernization plugin. On its own, it checks that `legacy/`, the folder holding the original code, is untouched. It does this by comparing file times against `PREFLIGHT.md`, and no version-control tool is run. It also lists the brief's unticked §7 questions and exit criteria. A person decides those, so the command tells Claude never to tick one.